**Unbuffered tool inputs: preview or ready? And which API carries them?**

The feature is fine-grained tool streaming, and the Messages API carries it, with a status of Available for all models. It delivers a tool's input while Claude generates it, skipping server-side buffering and JSON validation. To use it, enable streaming on your Messages request and flag each user-defined tool that needs it:

```json
{
  "name": "get_weather",
  "description": "Get current weather for a city",
  "eager_input_streaming": true,
  "input_schema": {
    "type": "object",
    "properties": {"city": {"type": "string"}},
    "required": ["city"]
  }
}
```

Fragments arrive as `input_json_delta` events, the same ones that standard tool use streams. The assembled string might not be valid JSON, so handle parse failures.